More than 190 header values, over 64 KiB of header names and values, a `host`, `hostHeader`, `sni` or `path` longer than 8 KiB each, or a `req` frame above 1 MiB: each earns a 400 with `X-Deny-Reason: bad_request`. Host is left out of the 190, a name without a value counts once, and all sizes are UTF-8 bytes. The refusal comes before the decider, the external process that rules on requests, sees anything. These caps are how srt-proxy, the Sandbox Runtime's standalone HTTP proxy from Anthropic, avoids passing along a request its decider could not read.